Twinkle Hub, a government open data listing in the Claude marketplace, includes procurement and property data for Taiwan. On the procurement side it covers tenders and awards since 2015. On the property side it covers three real-estate registries: the transaction registry, the pre-sale registry and the rental registry.